While planning a company's AI rollout, a program manager named Ines hears a proposal to launch first and write the rules next year. She has to decide where that work goes on the timeline.

Anthropic's Enterprise AI Transformation Guide takes a position on timing: "The earlier you prioritize governance and compliance, the more successful your AI transformation will be in the long-term." The guide treats governance within "Step 1: Lay the foundation," and describes a governance framework as enabling innovation while managing risk through policies that balance protection with productivity. On that advice, Ines would move the work toward the start of her plan, covering the four critical components the guide names: access controls, usage guidelines, quality standards and compliance protocols.